**`alias_to_canonical` and dropped names**

`alias_to_canonical` is the Python dict in the Claude Cookbook knowledge graph guide that maps each raw extracted name to its canonical name. It is filled only from the clusters that entity resolution returns. If `claude-sonnet-5-5` leaves a raw name out of every cluster, the dict has no entry for it, and the graph-building loop over `raw_entities` skips it with no error. A production resolver should give each unmatched name a single-element cluster as a fallback so that nothing is lost.

```python
for e in raw_entities:
    canonical = alias_to_canonical.get(e["name"])
    if canonical is None:
        continue
```